Pilot is the second phase of Anthropic's Claude Cowork rollout framework and runs through Months 2-3. Two or three champion teams, the early-adopter groups chosen in Month 1, run real workflows that are measured against defined evaluation criteria. They have weekly check-ins and demo their wins to adjacent teams. Anthropic's guide "Deploying Claude across your organization" lists three things to expect: measurable time savings, champions building and scheduling custom skills, and pull from other teams.